`Cargo.toml` in the `anthropic-sdk-rust` repository holds the crate's version, as does `Cargo.lock`. Its `rust-version` field gives the oldest supported compiler, and CI builds with that compiler. A dependency of generated code is changed in the generator. Other features, dependencies and examples are added to `Cargo.toml`, with the dependencies sorted by name, and the contributor then runs:

```
./scripts/lock
```